**From `available` to `active`**

A customer-owned Amazon S3 bucket reaches the `active` status when an Admin API request attaches it to a workspace. That status doesn't show that the attach has taken effect, and the first success ties the bucket to your organization in a way to treat as permanent. For Enterprise Frontier Safeguards (beta), the request is `POST /v1/organizations/workspaces/{workspace_id}`. The field that names the bucket, matching **Sealed Safety Data storage** in the Claude Console, is `inference_data_privacy.safeguards_storage` with type `external`. A Python version follows.

```python
import anthropic

client = anthropic.Anthropic()

workspace = client.beta.organization.workspaces.update(
    "wrkspc_01JwQvzr7rXLA5AGx3HKfFUJ",
    inference_data_privacy={
        "safeguards_storage": {
            "type": "external",
            "external_storage_id": "estrg_01SDCCSbTxrXDpWc1phhtcfK",
        },
        "human_review": {"type": "disabled"},
    },
    betas=["efs-2026-10-01"],
)

privacy = workspace.inference_data_privacy
if privacy and privacy.safeguards_storage:
    print(f"safeguards_storage: {privacy.safeguards_storage.type}")
```